Sofia coordinates volunteers for a food bank and wonders how Claude treats Slack guests across the charity's workspace. The volunteer who handles their systems calls Get Slack Workspace in the Claude Tag beta API:

```
GET /v1/organizations/claude_tag/slack_workspaces/{id}
```

By default, `settings` holds what the workspace itself stores. The `guest_policy` setting is null, which means it is not set on the workspace and is inherited. Adding `include_inherited=true` returns what applies in the workspace once the organization's Slack defaults are taken into account. If a settings level could not be read, that request fails with 503 rather than resolve against it. In both forms of the call, `sources` names the settings level that each value comes from, so the volunteer can also tell Sofia where the policy was set.